A startup founder, Malik, sells a commercial tool and wants his team to take part in the Model Context Protocol (MCP) project. He hesitates because he fears that joining would tie his hands, perhaps by stopping him from launching a product that competes with one from another participant.

The MCP Antitrust Policy removes that worry. Nothing in it prohibits or limits the ability of participants to make, sell or use any product, or otherwise to compete in the marketplace. The policy notes that the goal of antitrust laws is to encourage vigorous competition. Malik should also know its limit: it provides only general guidance on complying with antitrust law. If he has a specific question, such as one about a particular business arrangement, he should take it to his own legal counsel.